The skill named "ask" is included in Analytics Agent, a plugin in the Claude marketplace. It gets a number from data and shows how that number was calculated, presenting the result as a card. Its description says to use it when a question needs a number from a warehouse, database, CSV or SQLite file, and lists totals, rates, trends and "how do we calculate this?" as examples.